**Q: I write mostly C++ and someone told me there's an official Claude Code plugin for it. What is it, and what does it actually give me?**

The one you want is clangd-lsp. It lives at `plugins/clangd-lsp` in Anthropic's GitHub repository anthropics/claude-plugins-official, where the `/plugins` folder holds the plugins that Anthropic develops and maintains itself. The plugin provides clangd, a language server for C and C++, to Claude Code. Its README lists three things that it supplies: code intelligence, diagnostics and formatting. The same README also gives commands for installing clangd on macOS, Linux and Windows, and it points to the clangd website at clangd.llvm.org for more information.